**Eight GitHub events that allow progress tracking**

Four pull request events and four issue events make up the full list on which Claude Code Action v1.0 can force its tracking comments. On the issue side the list is `opened`, `edited`, `labeled` and `assigned`. On the pull request side it is `opened`, `synchronize`, `ready_for_review` and `reopened`. Outside those eight, the workflow gets an error if it sets the input that this limit applies to, `track_progress: true`.